**Q: Moving a customer off EFS: what changes in our requests? Do we drop the user profile ID?**

Keep the ID. To take a customer's traffic off Enterprise Frontier Safeguards (EFS) on Claude Platform, your platform changes the workspace that carries the requests: send them through the workspace without EFS. Continue including the customer's user profile ID on those requests as before.

The destination differs for a customer who is switching to zero data retention (ZDR). Send that customer's requests through the workspace for ZDR traffic, unless the rules for stopping ZDR apply to them.